Neither an account nor an API key is needed to use the seven tools of one U.S. state tax plugin in the Claude marketplace. All seven are read-only. What they return is reference information, and the plugin's listing warns that it is "not tax or legal advice." The plugin with these terms is AdvisorWorld Reference Data, which looks up and compares sourced state income, estate, and inheritance tax data.